**We're on Enterprise and I've always relied on `availableModels` in the admin console to limit Cowork as well. Is that still how it works?**

Not anymore. On November 30, 2026, claude.ai stopped applying the `availableModels` list from server-managed settings to Cowork sessions on Enterprise plans, and to conversations in the new unified Claude experience. Claude Code outside Cowork continues to obey the allowlist. Team plans behave differently: there, claude.ai applies the list to Cowork, the Claude Desktop app's agentic-work tab, as long as the list is non-empty. Enterprise admins who want a model kept out of Cowork disable it in Organization settings > Models.